**Q: I'm wiring up Zoom Docs access and tried to guess the address from the main Zoom MCP URL on `mcp-us.zoom.us`. What are the real endpoints for the Docs server?**

The host is different as well as the path. The `zoom-mcp` skill in the partner-built Zoom plugin for Claude (anthropics/knowledge-work-plugins) gives these endpoints for the dedicated Zoom Docs MCP server, which the plugin bundles as `zoom-docs-mcp`:

- Streamable HTTP, the recommended transport: `https://mcp.zoom.us/mcp/docs/streamable`
- SSE (server-sent events), the fallback: `https://mcp.zoom.us/mcp/docs/sse`

Notice that the Docs host is `mcp.zoom.us`, without the `-us` of the main server, and the path uses `/mcp/docs/` where the main server uses `/mcp/zoom/`. This server is purpose-built for creating and retrieving Zoom Docs.